Claude Opus 5.5 and Claude Sonnet 5.5 read the prompt cache at 0.05x the input price, which makes refreshing the 5-minute cache with keep-alive requests worthwhile under two conditions. Only 1 or 2 of every 20 gaps between requests fall between 5 minutes and an hour, and no gap lasts more than about half an hour. When both held, Anthropic measured keep-alive requests at default effort costing 8% to 13% less than the 1-hour duration on Claude Opus 5.5 and 8% to 16% less on Claude Sonnet 5.5.